**Q: If I blank when the ai-governance-legal interview asks for our automatic-no AI uses, I take it Claude has some categories to prompt me with?**

Yes. The cold-start-interview skill, which configures the ai-governance-legal plugin in Anthropic's claude-for-legal repository, gives Claude common categories to probe when a user is slow to name red lines, meaning the AI uses the company would stop immediately. There are five:

- biometric data
- emotion detection
- political/religious inference
- fully automated adverse decisions affecting employment or credit
- uses involving children

They serve as prompts for the conversation, since the question itself asks which use case is an automatic no for you.